**Keep or discard background work once you've interrupted**

Interrupting leaves a choice in Claude Managed Agents (beta): let the open workflow runs (background executions of the agent's programs) proceed, or end them with `result` `{"type": "stopped"}`. Runs might not proceed until you ask. Clear any blocker first, since otherwise your request gets a 400. At `idle` with `requires_action`, answer the waiting tool calls, unless the session has async tools, which can accept your message anyway. At `idle` with `budget_reached`, raise the budget or remove it. Then state your choice to the agent in a `user.message`.